**Branching from an earlier point in a session**

When a conversation went off course partway through, you can start a branch at an earlier message instead of at the end. In the Python Agent SDK, look up that message's `uuid`, for instance with `get_session_messages()`, and pass it to `fork_session()` as `up_to_message_id`. The chosen message is itself part of the copy, and anything after it is not. Skip the argument and the entire transcript is carried over.

```python
from claude_agent_sdk import fork_session, get_session_messages

session_id = "550e8400-e29b-41d4-a716-446655440000"
first_messages = get_session_messages(session_id, limit=4)
branch = fork_session(session_id, up_to_message_id=first_messages[-1].uuid)
```